Get chat messages does not return everything from a Claude Enterprise chat that continues in a session in the cloud. One gap in this Compliance API endpoint concerns files that Claude does not give the user. They stay in the session, as a script's intermediate files do. A message's `files` array omits them, its `generated_files` array omits them as well, and no endpoint downloads them.